**Finding the web address in an app's config**

All that a QA tester on a museum audio-guide project can find is a config file holding the agent server's URL, `https://cma.example.com`, and the server API key that the app uses. He wants to look around in a browser and assumes that he needs a separate dashboard URL plus that key.

He needs neither. A self-hosted Claude Managed Agents server serves its console, a webpage for creating agents and running sessions, at the address that applications call. He opens `https://cma.example.com/` in a browser and clicks **Continue with SSO**, and sign-in goes through the organization's identity provider.

The key in the config file won't get him in, because the console doesn't accept the server API key.